Imagine an agent in Claude Managed Agents that has a built-in tool, an MCP tool and a custom tool, and you want it to keep going no matter which one it is using. None of the three is left out: each kind can run while the agent carries on. Plan for every call to keep its time limit, unless the call runs as an MCP Task. The feature that provides this is async tools, in beta on select models.